Q: Locked out, lost MFA, need access to an app. Can Serval deal with those without a person picking up the ticket?

A: According to Serval's Claude Marketplace listing, yes. Serval handles password resets, MFA resets, and access requests in chat, "without a human in the queue." The idea is to resolve requests where employees already work, so the exchange happens in a chat tool rather than waiting in line for a technician. Serval's help desk agent operates in Slack or Microsoft Teams, and it relies only on workflows that admins have approved and published, so the resets and access grants it performs follow processes an admin has already reviewed.